Support for automatic context summaries somewhere on Claude Platform does not mean support on every cloud platform. Two models that appear for threshold compaction (beta) on the Claude API are listed on neither Microsoft Foundry variant, hosted on Azure or hosted on Anthropic, and not on Claude Models on Google Cloud (Google managed) either. One is Claude Haiku 4.5, which the Claude API lists for Managed Agents only, and the other is Claude Mythos Preview.